**Q: In the MCP Server Card Working Group, can the leads just decide everything themselves, including the technical design?**

Only some decisions are theirs alone. The WG Leads of the Model Context Protocol's Server Card Working Group act autonomously on meeting logistics and scheduling, on prioritizing proposals within the group, and on triaging and closing in-scope SEPs (MCP specification proposals). For SEP triage and closure, they must document their rationale. Technical design within the group's scope is different: it is settled by WG consensus. Approving a new WG Member is a separate matter again, and that authority sits with WG Member sponsors.